**A remote task that resumed unattended**

A task on a Linux SSH host can pick up again with no one at the computer, under the permission mode that was saved for it. This happens when Claude Desktop closed through a crash, an update or something similar, Claude Code ended partway through, and the app then reached the host again. Quitting the app normally stops it from happening. The behavior is the automatic restart that v6.6395.0 brought to third-party deployments on 2026-11-17.